**Q: I only want one or two of the S&P Global Plugin's skills. I believe Claude Desktop lets me add them separately, without the whole plugin. True?**

True. In Claude Desktop, open **Settings**, go to **Capabilities → Skills**, click **Add**, and upload the skill file or files from the anthropics/financial-services repository. You can install one skill or several, depending on what you need, and they are available in your Claude Desktop sessions immediately once uploaded. If you want individual skills in Claude Code instead, the S&P Global Plugin's README refers you to the instructions in the Claude Code documentation.